**Not proven: a domain status for Linked billing apps**

**Not proven**, still shown for a Linked billing app's domain after its TXT record was added, means that the DNS change hasn't taken effect, which can take up to 48 hours. Close the Claude Console dialog box and come back later. A developer who was publishing clicks **Publish app** again, and one who was changing a live app makes the same edit again. The Console supplies the same record until it expires. Linked billing is part of the Claude Platform OAuth beta.